Helen runs a small home bakery and plans her recipes and price lists with Claude Pro. A nasty virus once wiped her laptop, and since then she asks any online service whether it looks for weak spots and keeps malicious software out.

Anthropic names several system security measures that answer her question for consumer products such as Claude Free, Pro and Max, including Claude Code used from those accounts. It carries out regular security monitoring and vulnerability checks. It keeps anti-malware protection up to date. It also uses network segmentation, which means dividing a network into separate parts. These three are among a wider set of industry-standard measures that Anthropic applies to protect Helen's data, and the published list is not exhaustive.